**How do I get access to self-hosted Claude Managed Agents?**

*I'd like to run a Claude Managed Agents server myself, but I can't find a button to turn it on. Where do I sign up?*

You request access to self-hosted Claude Managed Agents by contacting your Anthropic account team. They are the people to ask if your organization doesn't have it yet.

Check first whether you already belong to a Claude Console organization that has been given access. If you do, sign in to the Claude Console at https://platform.claude.com, switch to that organization, and then reload the documentation page for self-hosted Claude Managed Agents that you were trying to read.